An administrator of self-hosted Claude Managed Agents may want a real number before deciding whether to review fewer agents. Risk detection reviews agent sessions in checks, with each review calling Claude Haiku 5.5, and the cost of the check that completed last is visible to administrators. The place to look for that amount is the **Risk detection** page.